A VPC endpoint for `bedrock-runtime` counts as sending requests straight to Amazon Bedrock, which Claude Desktop requires of the device before `/resume` can continue a Claude Code session saved on an SSH host. With Claude Desktop 7.37095.0 or later, a VPC endpoint for `bedrock-runtime-fips` or `bedrock-mantle` counts as well. The address is the one in `inferenceBedrockBaseUrl`, where a proxy or gateway address doesn't count.